**Handing off a task without leaving a laptop open**

Someone who wants to give Claude Code a task and then walk away would rather not leave their computer open until the work is done. Anthropic describes an option for this case: because the session is hosted on cloud infrastructure that Anthropic manages, closing the laptop does not stop it. The feature that works this way is called Claude Code cloud sessions.